`ant auth status` answers which credential the Claude Platform `ant` CLI has selected. The possible sources are an API key environment variable, an OAuth sign-in, federation, Google Cloud, or a profile (a stored, named sign-in).

```bash
ant auth status
```

The same output lists the active profile, the workspace to which the active token is scoped, and the paths of the configuration directory. Its purpose is diagnostic: run it to work out why a workload ended up with a credential or workspace that you didn't intend.